Sending audio from a virtual microphone in the Zoom Video SDK for Windows is done by calling `Send` on an `IZoomVideoSDKAudioSender`. The call takes `char* data`, `unsigned int dataLength` and `int sampleRate`, and its result is a `ZoomVideoSDKErrors` code. The sender pointer is delivered in the `onMicInitialize` callback, whose siblings are `onMicStartSend()`, `onMicStopSend()` and `onMicUninitialized()`. Those four callbacks make up `IZoomVideoSDKVirtualAudioMic`, documented in the partner-built Zoom plugin within anthropics/knowledge-work-plugins.

```cpp
// sender comes from onMicInitialize(IZoomVideoSDKAudioSender* sender)
ZoomVideoSDKErrors result = sender->Send(data, dataLength, sampleRate);
```